# Worked example: sorting a team's instructions in Claude Code

A team brings three requests, and each maps to a different file.

**"Claude should always know our build commands and architecture."** This is project context, so it goes in `CLAUDE.md` at the repository root, which loads every session. The team commits it. A global `CLAUDE.md` under `~/.claude/` would serve the same purpose for all of one person's projects.

**"Our testing conventions matter only for test files."** Topic-scoped instructions belong in `rules/*.md`, so the team creates and commits `.claude/rules/testing.md`. Rules can optionally be path-gated: with `paths` in the YAML frontmatter at the top of the file, a rule loads on demand for matching files, and without it the rule loads at session start. `paths` is the only field a rule accepts.

**"New hires want answers laid out as lessons."** Changing how Claude formats responses calls for an output style, a custom instruction set in `output-styles/*.md` that adjusts how Claude works. Styles can be project or global. The team writes `.claude/output-styles/teaching.md`:

```markdown
---
name: teaching
description: Explains each change step by step
---
Explain the reasoning for each change in numbered steps.
```

An output style accepts four frontmatter fields: `name`, `description`, `keep-coding-instructions` and `force-for-plugin`. New hires select the style with `/output-style`.

The rule and the style both use frontmatter, as do skills, command files and subagents, but every file type has a separate field list. `description` is valid in the style file and is not a rule field.